**PDF Token Saver: reading a PDF from its link**

PDF Token Saver is a plugin listed in the Claude marketplace on claude.com. Its workflow has two steps for the user: paste the link to a PDF, then ask a question about it. Claude reads the text of the document in order to answer.

The plugin's name refers to tokens, the units in which a language model counts the text it processes. According to the marketplace listing, reading the PDF's text this way "takes about half the tokens of an attached PDF on average." The figure is the listing's own claim. It is an approximate average, measured against attaching the PDF, so it does not promise the same saving for any one file.

Four kinds of material are named as the plugin's intended uses:

1. papers
2. long reports with page numbers
3. several PDFs at once
4. attached scans

The last item differs from the basic workflow, since a scan in this case arrives as an attachment and not as a pasted link.

Under the heading "What's included," the listing shows two components. The first is Pagespool for MarkItDown, which connects to `api.pagespool.com`. The second is named `pdf-token-saver`, a lowercase, hyphenated form of the plugin's own title. The listing also carries an "Add to Claude" link, which opens in a new tab.